**A video transcode ends, and the history still closes on a `user` message**

Picture a transcode job that runs as an async tool call on the Claude Messages API: it was answered as running, with the outcome due later. Claude's latest reply hit `max_tokens` in the middle of a tool call, so the application dropped it. Now the transcode ends. Because nothing followed the `user` message sent before that reply, the outcome belongs inside that same message, and a message can't hold two results for one call. An empty reply that gets dropped leads to the same handling, known as the case of a response left out of `messages`.